An operations analyst at a furniture retailer has only an opaque identifier for a credential store used by the company's agents. For an inventory sheet, she wants a readable name and whatever labels were attached to it.

Three read-only attributes of the `anthropic_beta_vault` data source supply this. The data source is part of the Anthropic Terraform provider, in public beta, and retrieves a vault, a store of credentials for use by agents during sessions. `display_name` is a String with the vault's human-readable name. `metadata` is a Map of String holding arbitrary key-value metadata attached to the vault. `id` is a String with the vault's unique identifier.

```hcl
variable "vault_id" {
  type = string
}

data "anthropic_beta_vault" "store" {
  vault_id = var.vault_id
}

output "inventory_row" {
  value = {
    id       = data.anthropic_beta_vault.store.id
    name     = data.anthropic_beta_vault.store.display_name
    metadata = data.anthropic_beta_vault.store.metadata
  }
}
```